**New to Microsoft Foundry, and ours is the Azure-hosted kind. What can I run if I want summaries of old turns without invalidating Claude's thinking?**

The feature you want is compaction and preserved thinking. On Microsoft Foundry (hosted on Azure), it is in beta through the Messages API for four models only: Claude Opus 5.5, Claude Sonnet 5.6, Claude Sonnet 5.5 and Claude Haiku 5.5. Requests need the `compact-2026-09-04` beta header. The hosting type matters, because Microsoft Foundry (hosted on Anthropic) supports nine models. The five missing from the Azure-hosted list are Claude Fable 5.2, Claude Fable 5.1, Claude Mythos 5.2, Claude Mythos 5.1 and Claude Opus 5.6.